**Q: Our dependency inventory lists `anthropic-ai/sdk` and `anthropics/anthropic-sdk-php` as separate items. Are we carrying two Claude libraries for PHP?**

Those are two names for one library, the Anthropic PHP SDK. `anthropic-ai/sdk` is its name on Packagist (https://packagist.org/packages/anthropic-ai/sdk), and it is the name you give Composer. `anthropics/anthropic-sdk-php` is its GitHub repository (https://github.com/anthropics/anthropic-sdk-php). Both halves differ: the prefix is `anthropic-ai` on Packagist but `anthropics` on GitHub, and the short `sdk` becomes `anthropic-sdk-php`. Merge the rows, with the Packagist name as the package and the GitHub name as the repository. Installation with the recommended Guzzle HTTP client looks like this:

```bash
composer require "anthropic-ai/sdk" "guzzlehttp/guzzle:^7"
```